**Design note: session budgets in multiagent Claude Managed Agents sessions**

A multiagent Managed Agents session runs work in several threads, and its agent can delegate to a roster of other agents. A session budget caps the session's list cost, which is its consumption priced at public list rates. The following behaviors shape a client's design.

*One shared pool.* All threads draw on a single budget, and per-thread caps do not exist. Each thread's consumption is priced at the model that served it.

*Overshoot grows with concurrency.* The platform checks consumed list cost before every model request and pauses the thread if the cap has been reached. Threads pause independently, and a request that crosses the cap finishes. This check allows an excess of at most one model request per running thread, so four running threads can overshoot by up to four requests.

*Session status can hide the cap.* A pending tool ask takes priority. If one thread is at `requires_action` and another is at `budget_reached`, the session reports `requires_action`. The client answers the ask as usual, since events that settle work in progress are not blocked by the budget.

*Interrupts do nothing once everything has paused.* With all threads paused at the cap, `user.interrupt` is accepted, left out of the event list and has no effect.

*Every model needs a list price.* A budgeted create returns a 400 if the agent or any roster agent uses an unpriced model, and the advisor's model counts. Should a running budgeted session's usage come to include such a model, budget changes are rejected, and the budget has to be removed for work to resume.